An operations lead at a tutoring company has learned that Anthropic flagged some of her organization's messages and passed them along for review. She holds the ID of one such record and wants to pull up that single record from a script.

The Claude API has a beta endpoint for this, Get Review Case. It reads one compliance review case, which is a record of an organization's messages that Anthropic flagged and sent to the organization to review. The request is a GET with the case ID in the path:

```
GET /v1/compliance/review/cases/{case_id}
```

She replaces `{case_id}` with the ID, which has the form `rvc_...`, and calls the endpoint with an Admin API key that has the `read:compliance_review_cases` scope. A successful call returns one `BetaComplianceReviewCase` object. That object lists the flagged messages by ID and doesn't include their content.